Suppose an agent has paused before a database migration, and the user is about to answer with a thumbs-up or the single word "go." A better reply states the action and where it applies, for example "Yes, run the migration on the staging database." Anthropic recommends this kind of explicit approval for Claude Fable 5.2 whenever you tell it to proceed, in place of a bare "continue."